`/auto-mode-setup`, the guided setup for auto mode in Claude Code, produces a draft of `autoMode.environment` entries, which tell the auto mode classifier which repos, buckets, and domains the user trusts. Once the user accepts that draft, Claude Code writes it to this file:

```
~/.claude/settings.json
```

The user is then spared writing those entries by hand.